# Linked billing launch questions and answers

Linked billing is a beta feature of Claude Platform OAuth apps on the Claude API. An operator's app, once approved by a customer, can bill Claude requests to that customer's Claude organization.

**Our test worked. Why can't a real customer link yet?**
The app has to be published. Testing runs against a test customer, a second organization of yours, and before the app is live only its **Test users** can link. Publishing is the step that follows a successful test.

**Who at the customer can approve the connection?**
A person holding the Admin or Billing role in their Claude organization. Say this in your product, display the product account being linked next to the link button, and ask the approver to check the Claude account on the approval page.

**What may we charge to them?**
Only Claude usage that the customer and their users cause in your product. Tell them this before they link.

**Where can a customer watch our app's spend?**
On the Linked platforms page of the Claude Console, which their Admin and Billing members can open. This month's spend against the cap appears within about a minute. This month's cost and usage figures follow every few hours.

**A customer-billed request raised our Requests and Tokens counts. Did we pay?**
Those two columns on your User profiles page count customer-billed requests too. The one that excludes them is **Your spend**.

**The request isn't on our User profiles page at all. Is something wrong?**
It may just be early. The page refreshes roughly hourly, and an individual request can need a few hours to appear.